The Claude Code Migration Kit's dependency-map prompt limits how long Claude keeps patching the map script. Claude stops after three failed review rounds, or sooner if the same category of miss keeps recurring, and brings the misses themselves to the human. According to the prompt, this usually means the dependencies aren't statically discoverable, and what to do about that is the human's decision rather than a reason for another script patch.